**Describing the cause of a deployment run, with metadata**

To record what set off a Managed Agents deployment run, together with metadata specific to that trigger, the Claude API beta defines two context types and joins them under one name. One is `BetaManagedAgentsScheduleTriggerContext` and the other is `BetaManagedAgentsManualTriggerContext`. A trigger context is either the first or the second.

```
BetaManagedAgentsTriggerContext = BetaManagedAgentsScheduleTriggerContext or BetaManagedAgentsManualTriggerContext
```

The union of the two, as the Deployment Runs reference names it, is `BetaManagedAgentsTriggerContext`.